**`org_domain_sso_enforcement_updated`**

`org_domain_sso_enforcement_updated` is a Claude Compliance API activity type, returned by `GET /v1/compliance/activities` as an `OrgDomainSSOEnforcementUpdated` object. It records that the single sign-on (SSO) requirement of a verified domain changed. The requirement is reported per surface, so claude.ai and the Console each have their own values in the record. The `domain` field is a required string that names the verified domain whose requirement changed.